**Troubleshooting: a member on a custom role can't create designs in Claude Enterprise**

*Symptom.* A member of a Claude Enterprise organization, whose role is set to "Custom," can open and comment on designs that colleagues share but can't make a new one with Claude Design. The administrator sees that "Claude Design [standalone]" is on in the member's role.

*Cause.* Two capabilities have similar names. "Claude Design [standalone]" only lets members move or download projects from the standalone version of Claude Design, which closed on December 14, 2026. It has no control over Claude Design in conversations and the Artifacts tab. That experience belongs to the Design capability, listed under Artifacts. Being able to open, comment on, and use shared designs is the expected behavior for someone without Design.

*Fix.* Go to Organization settings > Roles, edit one of the member's custom roles, and turn on Design. A member has a capability if any of their custom roles grants it, provided the feature is enabled at the organization level and the member hasn't disabled it in their own settings.

*Related checks.* Other creative tasks have their own switches in the role:

- If the member needs to create or edit design systems, look at the Design systems capability.
- If the member needs short motion pieces that play in place and export as video, look at the Motion capability.
- If the member needs to retrieve old projects from the closed standalone product, "Claude Design [standalone]" is the correct capability to leave on.